**I'm writing my own channel for Claude Code, and it obviously isn't on any approved list yet. How do I try it out?**

Use `--dangerously-load-development-channels`. During the research preview, the regular `--channels` flag takes only allowlisted plugins, so a custom channel (an MCP server that pushes events into a running session) is tested through the development flag. It accepts two forms:

```bash
claude --dangerously-load-development-channels plugin:<name>@<marketplace>
claude --dangerously-load-development-channels server:<name>
```

The flag doesn't show up in `claude --help` during the preview, but it works. Organization policy still applies: when the managed setting `channelsEnabled` is off, all channels are blocked, including those loaded with this flag.